A supervising attorney is about to let her team use an AI drafting tool and has three questions. How will she know which case references to double-check? How does the tool label privileged material? Could a letter go out before anyone approves it?

The README of the IP Counsel Plugin (`ip-legal`), part of Anthropic's claude-for-legal repository, describes a safeguard for each. Citations are tagged by source, so a reader can tell which came from a research tool and which still need checking. Privilege markers are applied conservatively, "so nothing waives by accident." Consequential actions, which the README lists as filing, sending and executing, are gated behind explicit confirmation. In practice she reads the tags to decide where to spend verification time, and a filing or letter waits at the gate until someone explicitly confirms it.